**What loop shape consumes a Claude stream?**

*I come from callback-style code, so I went looking for somewhere to register a handler on my stream. How am I meant to process what comes back in the Claude API Rust SDK?*

You pull the events yourself in a `while let` loop around `try_next()`:

```rust
let mut stream = client.messages().create_stream(params).accumulate().await?;
while let Some(event) = stream.try_next().await? {
    if let Some(text) = event.text_delta() {
        print!("{text}");
    }
}
```

Each pass awaits the next stream event and binds it to `event`. The `?` passes any error up to the caller, and the loop finishes when `try_next()` yields no further event. Inside the body, `event.text_delta()` gives you the piece of text carried by a text delta event. An API error in the middle of the stream is `anthropic::StreamError::Event`.